Headcount makes a poor forecasting unit, as an analyst at a parcel-locker network found out. He tried to predict the cost of automated session reviews from the number of staff who use the company's agents on self-hosted Claude Managed Agents, and his estimates never matched.

Risk detection, the feature that runs those reviews, counts usage from the sessions that each check reviews. His model therefore needs two inputs. For the first check, the input is the sessions from the last 28 days. For every daily check after that, it is the sessions that are new or have changed since the previous check.

Each review is a call to Claude Haiku 5.5 through the server's inference provider, which bills for it. He rebuilds the forecast with one line for the 28-day first check and a recurring line for daily session activity.